**`output_config` in the Anthropic Ruby SDK: accepted forms**

`output_config` is the request parameter that sets the expected response format for structured outputs, the feature that makes Claude's reply follow a JSON schema. The Anthropic Ruby SDK accepts two forms. The first, `{format: MyModel}`, passes an `Anthropic::BaseModel` class directly. The second, `{format: {type: :json_schema, schema: {...}}}`, passes a raw JSON schema, with `{...}` standing for the schema itself.

```ruby
# Form 1: a BaseModel class
output_config: {format: MyModel}

# Form 2: a raw JSON schema
output_config: {format: {type: :json_schema, schema: {...}}}
```